VideoDB's connector for Claude handles transcription and captions. Its marketplace listing names three things under this capability: transcribing speech into timestamped text, retrieving transcripts, and adding burned-in subtitles, meaning subtitles that become part of the video picture itself. One prompt the listing suggests is "Transcribe this video and add in captions."